**`mcp_servers` in the Message Batches API**

`mcp_servers` is the request parameter of Claude's MCP connector, a beta feature that connects to remote Model Context Protocol (MCP) servers without a separate MCP client. The parameter is accepted in Message Batches API requests as well as in regular Messages API requests. Pricing for MCP tool calls doesn't change between the two: a call made through the Batches API is priced the same as one made in a regular Messages API request.